A platform engineer at a logistics company set up her build pipeline months ago so that it trades its own identity token for Claude API access, with no stored key. Now she wants to correct one label on that setup without deleting it and starting over.

That setup is a federation rule, part of workload identity federation: it binds an external OIDC identity to Anthropic and mints OAuth access tokens. The Claude API's beta Update Federation Rule endpoint, `POST /v1/organizations/federation_rules/{federation_rule_id}`, changes such a rule partially. The `federation_rule_id` path parameter says which rule to edit, and the body carries the changes. She authenticates with an OAuth access token that has the `org:admin` scope, since Admin API keys are not accepted.

```bash
curl https://api.anthropic.com/v1/organizations/federation_rules/$FEDERATION_RULE_ID \
    -H 'Content-Type: application/json' \
    -H 'anthropic-version: 2026-10-21' \
    -H "Authorization: Bearer $OAUTH_TOKEN" \
    -d '{"description": "Nightly route-planning build"}'
```